Moving to Claude from another AI assistant doesn't have to mean leaving behind what that assistant remembered, since those memories can be brought into Claude. Going the other way, a person who wants a backup of what Claude remembers, or who is migrating to a different service, can take that memory out. Both tasks use Claude's memory import and export feature, which is still experimental and under active development.